Recurring work, such as a daily report produced by an agent, calls for sessions that begin on a timetable instead of waiting for someone to launch each one. For developers using Claude Managed Agents through Amazon Bedrock, where the feature is in beta, AWS has a service that can start those sessions on a schedule: Amazon EventBridge Scheduler.